The Claude Tag gateway sample (anthropics/claude-tag-wif-gateway-sample) accepts one signing algorithm for identity tokens, ES256. Tokens using `alg=none` and algorithm-confusion attempts are rejected before any key lookup. Signing keys are stored per issuer, and the token's `iss` claim selects which set applies. That claim must exactly equal an accepted issuer; a token that names some other issuer is turned away before key lookup as well. The gateway never checks a token against the keys of a different issuer.